Before C# code can create an `AnthropicClient` and send requests to the Claude API, the project has to reference the library that defines it. That library, the Anthropic C# SDK, requires .NET Standard 2.0 or later and is distributed through NuGet. Running `dotnet add package Anthropic` installs it. The one-word package name is `Anthropic`, which identifies the official SDK from version 10 onward, and its NuGet page is https://www.nuget.org/packages/Anthropic.